**We store both the `uprof_…` and the `ocon_…` ID for each linked customer. Which one goes in the revoke call?**

Send one or the other. In Claude Platform OAuth Linked billing (beta), a request to `https://auth.claude.com/v1/oauth/revoke` identifies its target in either of two ways:

- `connection_id` (`ocon_…`) ends exactly that connection. Since you have it, this is the one to use.
- `user_profile_id` (`uprof_…`) goes in place of `connection_id` and ends all connections that your app has on that user profile.

The profile form reaches further than your records might suggest. If the customer made another connection to your app after you saved your IDs, `user_profile_id` ends that one too, while `connection_id` touches only the connection it names.